`workflows`, `subagents` and `advisor` are the three optional members of a `multiagent` setting of type `multiagent_20261001` in Claude Managed Agents (beta). Each one is `{type: "enabled"}` or `{type: "disabled"}`. The first two default to enabled. `advisor` defaults to disabled and requires a `model` once it is enabled. This config turns workflows off and leaves the other defaults alone:

```json
"multiagent": {
  "type": "multiagent_20261001",
  "workflows": { "type": "disabled" }
}
```

An existing agent may carry the older `coordinator` type instead.